**Worked example: plan first, then act, with two sessions (Python SDK)**

A refactoring bot built on the Claude Agent SDK uses plan mode to draft its changes before making them. Its maintainer is moving it to Claude Managed Agents (beta), where Anthropic runs the agent loop. In exchange, plan mode, output styles, slash commands, `PreToolUse` / `PostToolUse` hooks and `max_turns` become the client's responsibility.

She sets up the basics first: an environment with the networking and runtimes that the bot needs, and an agent definition holding the ported system prompt and tool selection. The local files that the bot reads are uploaded through the Files API and mounted as `resources` (left out of the code below). The bot has no custom tools; if it did, their handlers would run in the event loop in response to `agent.custom_tool_use` events.

The loop itself becomes a session plus its event stream. Plan mode becomes two sessions: a planning-only session, then a second one that runs the plan.

```python
def run_session(text: str) -> str:
    session = client.beta.sessions.create(
        agent={"type": "agent", "id": agent.id, "version": agent.version},
        environment_id=environment.id,
    )
    parts = []
    with client.beta.sessions.events.stream(session.id) as stream:
        client.beta.sessions.events.send(
            session.id,
            events=[{"type": "user.message", "content": [{"type": "text", "text": text}]}],
        )
        for event in stream:
            match event.type:
                case "agent.message":
                    parts += [b.text for b in event.content if b.type == "text"]
                case "session.status_idle":
                    if event.stop_reason and event.stop_reason.type == "end_turn":
                        break
    return "\n".join(parts)


plan = run_session("Write a plan for renaming the config module. Change nothing.")
result = run_session(f"Carry out this plan:\n{plan}")
```

`client.beta.sessions.create()` corresponds to `POST /v1/sessions` and to `ant beta:sessions create` in the CLI. The stream call corresponds to `GET /v1/sessions/{session_id}/events/stream` and to `ant beta:sessions:events stream`.

Before any production traffic reaches the migrated flow, she runs a test session.